**Troubleshooting an MCP client against a server that follows SEP-1699**

SEP-1699 is a Model Context Protocol (MCP) proposal, created on 2025-10-22, that lets servers on the Streamable HTTP transport close a server-sent events (SSE) connection early. The entries below describe the design as accepted. The current MCP specification and its changelog hold the authoritative requirements.

*Symptom: the first event on the stream has an `id` but its `data` is an empty string.*
This is the priming event that a server must send when it starts a stream, and the SSE standard explicitly permits empty `data`. The client should record the `id` for `Last-Event-ID` and otherwise ignore the event. The event handler callback should not be called for it.

*Symptom: the connection closes before the JSON-RPC response arrives.*
A server may do this deliberately once it has sent an event ID. The client treats the disconnection exactly as it would treat a network failure and attempts to reconnect.

*Symptom: the client reconnects too often.*
Look for a `retry` field in the events that the server sent. It indicates how long to wait before reconnecting, and clients MUST respect it. If none was sent, the fix belongs to the server, which SHOULD send one to prevent excessive reconnecting or polling.

*Symptom: a client written before SEP-1699 does not recover from the disconnect.*
Check its resume handling. SEP-1699 reports no backward incompatibility between an old client and a new server only if the client already implements proper SSE resuming logic. Such a client should read an at-will disconnect as a network failure, and `retry` is already part of the SSE standard.